Creating a first autonomous agent with the Claude API is a task for developers, and Claude Academy has an entry point aimed at them. It follows an introduction to Claude Managed Agents, the API suite for building agents meant for production, in the collection on human-agent teams. The title to look for is "Get started with Claude Managed Agents".